**`description`: the biggest lever on tool performance**

`description` is the plain text field of a Claude API tool definition, and making it extremely detailed is by far the most important factor in tool performance on supported models such as `claude-opus-5-6`. A complete one answers these points:

- what the tool does
- when it should be used, and when it shouldn't
- what each parameter means and how it changes the tool's behavior
- caveats or limitations, such as information the tool does not return

The target is at least 3–4 sentences per tool, and longer when the tool is complex.